**Scope of the `data_refreshed_at` timestamp**

`data_refreshed_at` works across requests and not across pages. Each Usage and Cost Analytics API response carries it next to `data`, so differing values on two requests, such as a beta project report and its total, mean that the data was refreshed in between. Within one report, all pages repeat the first page's timestamp even though results can change from page to page. Java and PHP name it `dataRefreshedAt`; C# and Go name it `DataRefreshedAt`, beside `Data`.